Prompts written with a different model in mind may need a second look on Claude Fable 5.2, which has behavioral differences and prompting patterns of its own. A developer who wants to learn how `claude-fable-5-2` behaves differently, and which patterns apply to it in particular, will find both in the Anthropic guide titled "Prompting Claude Fable 5.2".